**Q: I'm new to the Zoom Meeting SDK on Windows. When a sharing event comes in, how can I tell whether it was me or another person who started sharing?**

Look at the `SharingStatus` value, which the share listener receives in `onSharingStatus(SharingStatus status, unsigned int userId)`. According to the Windows Meeting SDK guide in the partner-built Zoom plugin for Claude (anthropics/knowledge-work-plugins), `Sharing_Self_Send_Begin` and `Sharing_Self_Send_End` mean you started or stopped sharing. `Sharing_Other_Share_Begin` and `Sharing_Other_Share_End` mean someone else started or stopped. A separate value, `Sharing_View_Other_Sharing`, indicates that you are viewing someone's share. These five values appear in the enum as follows:

```cpp
Sharing_Self_Send_Begin,     // You started sharing
Sharing_Self_Send_End,       // You stopped sharing
Sharing_Other_Share_Begin,   // Someone else started sharing
Sharing_Other_Share_End,     // Someone else stopped sharing
Sharing_View_Other_Sharing,  // Viewing someone's share
```